**Q: I'm drawing a data-flow diagram for Claude in Microsoft Foundry. We use "Hosted on Azure", so I've drawn everything inside the Azure box. Correct?**

Not quite: one category belongs outside the box. For deployments hosted on Azure, operational data that contains no prompts or completions is stored on Anthropic's systems outside Azure. Examples of that data are safety classifier scores, identifiers, and usage and billing data. The content side does belong in your Azure box, since Anthropic processes prompts and completions on Azure infrastructure and keeps retained content there. An accurate diagram therefore shows two locations: Azure for prompts, completions and retained content, and Anthropic's systems for operational records that hold none of that text.